For a math study site written in Go, a developer wants the simplest possible thing first: send one student question to Claude and get an answer back, with failures handled in the usual Go way.

In the Anthropic Go SDK that call is `client.Messages.New`. Its first argument is a context, and its second is an `anthropic.MessageNewParams` struct describing the request. Two values come back, the message and an error.

```go
client := anthropic.NewClient()
message, err := client.Messages.New(context.TODO(), anthropic.MessageNewParams{
	MaxTokens: 1024,
	Messages: []anthropic.MessageParam{
		anthropic.NewUserMessage(anthropic.NewTextBlock("What is a quaternion?")),
	},
	Model: anthropic.ModelClaudeOpus5_6,
})
if err != nil {
	panic(err.Error())
}
```

The question is wrapped twice: `anthropic.NewTextBlock` makes a text block, and `anthropic.NewUserMessage` turns it into a user turn. The struct also sets `MaxTokens` to 1024 and picks the model with the constant `anthropic.ModelClaudeOpus5_6`.